**`ANTHROPIC_API_KEY` in the Claude Agent SDK cookbook**

`ANTHROPIC_API_KEY` is the entry in the `.env` file that holds the Claude API key needed by the Claude Agent SDK recipes in Anthropic's claude-cookbooks repository. To obtain a key, visit platform.claude.com, sign up or log in, and click "Get API keys". The copied key is then pasted into `.env` after the equals sign:

```
ANTHROPIC_API_KEY=
```